**I opened the log file from claude-code-base-action and I believe Claude's text isn't at the top level of each event but nested inside the message. Is that so?**

Yes. The Claude Code Base Action's `execution_file` output is the path to a JSON execution log. A comment in the README's PR review script explains the layout: the SDK writes top-level events that carry a `type`, and assistant text is nested under `message.content`. That field is an array of blocks, and the text lives in blocks whose `type` is `text`. The script reads an assistant event (`entry`) this way:

```js
review = entry.message.content
  .filter((block) => block?.type === 'text' && typeof block.text === 'string')
  .map((block) => block.text)
  .join('\n');
```

Before doing so, it confirms that `entry?.type` is `'assistant'` and that `entry.message?.content` is an array.